A freelance finance assistant is preparing a note on what a dental practice owes its suppliers. All she has is a shortened list of the largest balances, with a sum attached. She asks how that sum can be shown honestly.

The QuickBooks report traps file in Anthropic's Small Business plugin tells skills never to quote `summary.totalReceivables` or `summary.totalPayables` from a constrained call, meaning an aging call limited to a subset of rows, for example with `top_n`. Those fields are computed over only the returned rows and carry no label saying they are partial.

The normal source for a true total is a separate call for the balance-sheet A/R or A/P line. If only the constrained call is available, the file says to label the figure "top N only" in the output and to say so out loud.